**Sorting user profiles by name with the C# SDK**

Getting the user profile list in name order became possible in the Anthropic C# SDK through `order_by=name`. The release that introduced it also put `external_user_onboarded_at` on user profiles, let callers page through organization rate limit list endpoints, and covered organization compliance settings in the Admin API. That release was version 12.45.0, dated 2026-09-01.